Priya, a backend engineer at a logistics firm, had been trying a different model in Claude Code all morning and wanted to go back to whatever the tool normally uses. She typed `/model default` and got a refusal beginning "Can't switch to the default model".

Claude Code shows this message when you pick the Default model, either with `/model default` or by selecting the Default row in the `/model` picker, and it refuses the switch under your organization's managed settings. The session keeps running on the model it already had. The wording after the colon names the cause. A `deniedModels` deny list may block the model that Default resolves to, an `availableModels` allowlist with `availableModelsMatch` set to `"exact"` may leave that model out, or Claude Code may have been unable to read the managed settings. Priya should read that wording first, because the fix depends on it.